One hundred US dollars a month shows up twice among the Claude API credits included with subscriptions: it is the credit for a Claude Max plan and also the amount that each Premium seat adds on a Claude Team plan. Double that figure, $200 USD, belongs to Claude Ultra, while $20 USD is what a Standard seat on Team contributes. A ceiling of $500 USD applies to the pooled Team total. Paying a discounted price doesn't lower the per-seat figures, since the Nonprofit and Scientists Team plans match regular Team.